**Questions and answers: who decides what in a matter briefing**

These questions concern the `matter-briefing` skill in the `litigation-legal` plugin of Anthropic's claude-for-legal repository.

*What is the briefing for?*
Its stated purpose is to give counsel a clean read on one matter "in the time it takes to walk to a conference room." The read covers current posture, what's changed, what's next and what's worth reconsidering.

*Does the risk re-assessment check change the rating?*
No. The skill describes the check as "a prompt, not an answer." It asks whether the `risk:` rating still fits and whether the `materiality:` category still matches, given that new facts might push toward reserve or disclosure. It also asks whether the matter needs a new stakeholder, for example the CISO (chief information security officer) after a discovery development.

*How does counsel act on a rating that no longer fits?*
Re-triage goes through `/matter-update` with field changes. The briefing skill only reads the record and does not write to it.

*Will the briefing say who is likely to win?*
It will not. Predicting outcomes is outside the skill, which treats the risk rating as a captured judgment and not a forecast.

*Does it recommend a strategy?*
Strategy is also excluded. The skill raises questions and leaves counsel to answer them.

*How does the briefing end?*
It closes with a next-steps decision tree built per the `## Outputs` section of the plugin's CLAUDE.md. Claude is told to adapt the five default branches (draft the X, escalate, get more facts, watch and wait, something else) to the briefing at hand, and the lawyer picks.